**A hotel rate updater gets an answer it didn't finish reading**

Every night, a small hotel group's agent clicks through an old desktop booking program to change room prices. After the developer switches it to Claude Opus 5.5 on the Claude API, each run dies at once, and her log cuts the error short:

```text
'claude-opus-5-5' does not support tool types: computer_20251124.
```

This 400 `invalid_request_error` names two things: the model and the tool type it rejected, here a version of the computer use tool. The part her log trimmed is the most useful. After the words `Did you mean one of`, the message lists the tool types that the model accepts. She should print the full message and choose from that list. The Claude API returns the same message for any Anthropic-defined tool type that a model doesn't support, not only for computer use versions.